`render_all.sh`, the script that turns `lesson.json` into Word documents in the `k12-lesson-plan-creation` skill (anthropics/k12-teacher-skills), can exit with an error. In that case the skill tells Claude to fix `lesson.json` and then rerun the script. According to the skill, the cause is almost always malformed JSON in that file.

```bash
bash scripts/render_all.sh lesson.json "$OUTPUT_DIR"
```